**Shutting down a staging environment in Claude Managed Agents. Ruby. `delete` or something gentler?**

It depends on whether any session still points at the environment. The Ruby SDK has two calls under `client.beta.environments`, both taking the environment ID:

```ruby
client.beta.environments.archive(environment.id)  # read-only; existing sessions continue
client.beta.environments.delete(environment.id)   # only when no session references it
```

Deletion has a precondition: `delete` works only if zero sessions reference that environment. When staging still has sessions doing work, choose `archive`. An archived environment becomes read-only, and the sessions already using it carry on running. Once nothing references the environment, `delete` is available to remove it. Both methods live in the SDK's beta namespace.